A front-end designer pastes a screenshot of a broken layout into Claude Code and wants Claude to be able to work with it as an actual file, without stopping to ask for approval to open something she just supplied. Claude Code 2.1.275 improved the handling of pasted and attached images to allow this. The images are now saved in a location where Claude can open them as files without a permission prompt. The improvement includes Desktop and VS Code, so it holds when she switches to either one. There is no extra step on her side: she pastes or attaches the image as usual, and both methods are covered.